Sam supports the sales staff at a manufacturer that uses Claude through Azure AI Foundry. He plans to have users sign in by typing a short code at microsoft.com/devicelogin, and he has just created an Entra ID app registration with public client flows turned off.

Two things need doing in his Claude Desktop on 3P rollout. First, he sets `inferenceFoundryClientId` ("Entra ID client ID"), a string key available since version 1.9255.0, to the application (client) ID of that Entra ID app registration. Second, he enables **Allow public client flows** on the registration, because device-code sign-in, the code-entry flow he chose, requires the app to allow public client flows. Device code is the default of `inferenceFoundryAuthFlow`; its `browser` option works with that setting disabled. If a bootstrap server delivers the client ID, users may have to approve it first.